**One nightly job that shelves sessions and threads**

A podcast-production tool uses agent sessions to draft show notes. Its developer is writing a nightly job that shelves finished work, sometimes a whole session and sometimes a single thread inside one. She searches for a separate thread permission and finds nothing.

On Claude Models on Google Cloud (Anthropic managed), a single Google Cloud IAM permission, `sessions.archive`, authorizes both operations:

```
POST /v1/sessions/{session_id}/archive
POST /v1/sessions/{session_id}/threads/{thread_id}/archive
```

Archiving a thread is checked against `sessions.archive` rather than `sessions.update`. The predefined roles `roles/claude.user` and `roles/claude.admin` contain it, so the job's identity needs one of them, granted on the Google Cloud project. With `roles/claude.viewer`, the job could read sessions and threads, but either archive call would return an HTTP 403 error.